Moving an agent that researches the web onto Amazon Bedrock requires a change of tools. Bedrock offers neither the web search tool nor the web fetch tool of Claude Managed Agents; for searching, the agent can turn to AWS's Web Search Tool via Amazon Bedrock AgentCore Gateway. Managed Agents tools are otherwise in beta on Bedrock, as they are on Claude Platform on AWS and the Claude API, and the header that identifies this beta is `managed-agents-2026-04-01`.